`caseIdentifierUUID` is one of three things the `k12-lesson-plan-creation` skill extracts from the standard it has chosen in the Learning Commons Knowledge Graph. The other two are the verbatim statement text and the standard's `code`. Claude is told to store the `caseIdentifierUUID` because all subsequent calls to the graph require it. For a statement with lettered sub-parts, the verbatim quote consists of the sub-part or sub-parts the lesson targets, and the parent is named by code.